**Q: We invoice in euros. Do I have to convert the amount thresholds in the business-pulse skill from dollars before they make sense for us?**

You don't. The business-pulse skill in Anthropic's Small Business plugin reads its amount thresholds in the business's own currency, so "200" means 200 of whatever you invoice in. For your company that is 200 euros, and the yellow flag for a failed transaction over 200 applies at that figure. The skill's thresholds file calls these amounts attention lines rather than legal ones, which is why no conversion is needed. It points to `../../../shared/currency-and-locale.md` for the currency rule.